A `stop_reason` of `tool_use` in a Claude API response signals that Claude has determined a tool is needed and has generated a tool use request. The developer handles what follows: extract the tool input from Claude's request, execute the tool client-side, and send the results back to Claude. This workflow was described in the Claude documentation used as the knowledge base for the Claude Cookbook guide "Retrieval augmented generation", published July 2, 2024.